# Timeline: Claude Code behavior changes to check when upgrading

An upgrade across Claude Code 2.1.261, 2.1.265 and 2.1.267 brings changes to sign-in, editing keys, session lists and self-hosted runners.

**2.1.261**

The prompt's word-editing keys were aligned with Bash. Ctrl+W removes text back to the previous whitespace, Alt+F and Alt+D stop at the end of a word, and punctuation counts as a word separator. As part of this change, the `keybindingFlavor` setting stopped having any effect.

Machines with `forceLoginMethod: "gateway"` pinned in managed settings began disregarding any API key or claude.ai login left on them, asking for `/login` instead. The change did not touch Bedrock, Vertex AI or Foundry sessions.

**2.1.263**

This release listed bug fixes and reliability improvements.

**2.1.265**

A second managed setting, `forceLoginGatewayUrl`, gained comparable behavior. A machine that has it is a Claude apps gateway session from the moment it starts, as with `forceLoginMethod: "gateway"`, and a leftover claude.ai login or API key goes unused.

In VS Code, Claude Code started archiving sessions automatically once they have been inactive for a set period. A new setting named "Archive inactive sessions" controls the period, and its default is 14 days.

**2.1.267**

For the self-hosted runner, the `--use-anthropic-git-proxy` option became something the runner reports to the server at registration. The option also prints a warning for every session that still clones by way of the legacy git proxy.